Before recommending an add-on to a pest-control client, a freelance operations consultant wants a quick count of what it can do and how much of that is looking things up versus adding or changing records. For the Jobber plugin, which brings a user's Jobber business context into Claude, the Claude marketplace listing shows 20 tools. Their names sort into four groups by first word. Three are create tools, such as `create_client`. Seven are get tools, such as `get_invoice`. Another seven are search tools, such as `search_jobs`, and the last three are update tools, such as `update_property`. The consultant can report that 14 of the 20 names begin with get or search, while six begin with create or update.